Priya administers Claude for a logistics company on Claude Enterprise. A data team had its own Claude Code configuration, the project has ended, and she wants that group-specific configuration removed from a script instead of by hand.

The Claude Code Managed Settings API covers this. Its Delete RBAC Group Claude Code Managed Settings endpoint removes the managed settings attached to one RBAC Group, identified by the group's ID:

```
DELETE /v1/organizations/claude_code/managed_settings/rbac_groups/{rbac_group_id}
```

The API is in beta and only Claude Enterprise organizations can use it, so Priya's plan qualifies. Her organization must also be enabled for the beta. She authenticates with an organization-level Admin API key carrying the `write:claude_code_managed_settings` scope and sends `anthropic-beta: ce-claude-code-managed-settings-2026-10-06` with the request.